An IT administrator at an architecture firm distributes a tool for Claude to all staff through the company's Claude Desktop configuration. One engineer connects to a rendering server over SSH and asks whether he needs to install that tool on the server too.

The place where it runs is already decided by how it was delivered. In a Claude Desktop SSH remote session, an MCP server added as a managed MCP server (listed in `managedMcpServers`) runs on, or is reached from, the device, meaning the engineer's own computer. The same is true of an MCP server in a plugin in the `org-plugins` directory. The Claude Code engine itself runs on the SSH host, but these two kinds of server don't follow it there. The administrator can tell the engineer that this tool starts or connects from his computer, not from the rendering server.